**Q: I use Claude Code through WSL and can't move my project or change my setup right now. Can I phrase my requests differently to get better search results?**

Yes, narrower requests help. On WSL, disk read penalties from working across file systems may make Claude Code's searches slow or incomplete, so reduce the number of files that have to be searched. Name a directory or a file type in the prompt.

A prompt scoped to part of the project:

> Search for JWT validation logic in the auth-service package

A prompt scoped to a file type:

> Find use of md5 hash in JS files

The first limits the search to one package, and the second limits it to JavaScript files.